After an acquisition, an infrastructure engineer inherits a set of poorly documented systems that nobody on her team has touched. She spends her days directing helpers and piecing together their reports, and she wants to know whether a model could take on that coordinating role. An unnamed customer quoted on Anthropic's AI agents solutions page described this experience with Claude Fable 5.2: "You can just throw Claude Fable 5.2 at new, ambiguous systems it has never seen before, and it will figure out how to actually work within them." The customer compared the model to "an incident commander that can send out faster models to get quick signals and coordinate." According to that customer, the arrangement "removes that burden from me as an operator." The account is one customer's testimonial about Claude Fable 5.2.